**Q: Claude Duet is a separate phone app, and on my laptop I'd use the browser. Is that how it works?**

Yes. Claude Duet is a standalone app, available for iOS and Android. On a computer, you can open it on the web at claude.ai. Being standalone does not mean a separate account: Claude Duet uses your Claude account, including its memory, skills and connectors. Anthropic offers this proactive agent as a research preview on a waitlist for Claude Pro and Max subscribers in the US.